# "Can I flip the switch yet?"

An Owner at a ferry operator wants the company's screening service to start receiving uploaded files themselves. The developer knows the service's web framework rejects bodies above 16 MiB.

The switch is **Send file content**, part of the beta file checks in Inference hooks, which only Claude Enterprise organizations have. Anthropic's requests to the AI security server are called frames, and a frame of any kind never exceeds 64 MiB. Many servers' default body limits are far lower. One of two things must happen before the Owner turns the setting on:

1. The server accepts request bodies up to 64 MiB.
2. An Owner lowers **Largest file size (MB)** so that file frames stay under what the server accepts.

The second route affects file frames only. Prompt frames, which carry the conversation transcript, don't get smaller when that limit drops.